One EVM address can show up in several checksummed forms that differ only in upper- and lowercase letters. To avoid treating those variants as separate counterparties, comparison for deduplication happens on the lowercase form, while the address written to the output keeps its original casing. This rule belongs to tres-export-3rd-party-contacts, the address-export skill in the TRES Finance plugin for Claude Code.